**So no dataclasses at all in anthropic-sdk-python, even for a record that never leaves the SDK's internals?**

That's right. According to the repository's CLAUDE.md contributor guide, structured data in the Anthropic Python SDK is a `BaseModel` from `anthropic._models` everywhere, and internal-only records are included. `@dataclass` is not used.

A related rule covers data that hasn't been validated. Contributors might be tempted to write a second, lenient copy of a model to hold it, and the guide says not to. `BaseModel.construct()` skips validation, so the existing model can hold the unvalidated data when it is built with `construct()`.